The "Communication Flow Diagram" for the Claude Agent SDK research agent, in Anthropic's `anthropics/claude-cookbooks` GitHub repository, describes an exchange among three participants: User, Agent and Tools. It begins when the user sends a query to the agent. The agent then enters a loop labeled "Until Complete", in which it thinks, sends a search or read request to its tools, and receives their results. After the loop ends, the agent returns an answer to the user. The diagram is in `claude_agent_sdk/research_agent/architecture_diagram.md`.